**Two extra sentences for a fuller result**

When a four-word request like "Create an analytics dashboard" is all a prompt contains, it says nothing about how rich the result should be. Appending "Include as many relevant features and interactions as possible. Go beyond the basics to create a fully-featured implementation." states that ambition directly. On current Claude models, such as Claude 4.6 and later, words that ask for greater detail and quality can make the output better. Added phrases of this kind are called modifiers.